A Go service that wants to inspect an organization's telemetry destinations has two beta reads available. GET /v1/organizations/telemetry_destinations yields a page of `anthropic.BetaTelemetryDestination` values, and GET /v1/organizations/telemetry_destinations/{destination_id} yields the one destination whose ID is supplied. The matching methods in the Anthropic Go SDK are `List` and `Get` on `client.Beta.Organization.TelemetryDestinations`:

```go
client.Beta.Organization.TelemetryDestinations.List(ctx context.Context, params anthropic.BetaOrganizationTelemetryDestinationListParams) (*pagination.PageCursor[anthropic.BetaTelemetryDestination], error)
client.Beta.Organization.TelemetryDestinations.Get(ctx context.Context, destinationID string, query anthropic.BetaOrganizationTelemetryDestinationGetParams) (*anthropic.BetaTelemetryDestination, error)
```